**Q: I cloned anthropics/launch-your-agent and found a file called examples-bank.md. What is it, and can I trust what it says?**

It is the example bank of the launch-your-agent skill, a Claude Code skill for building on Claude Managed Agents (CMA). The file sits at `.claude/skills/launch-your-agent/references/examples-bank.md` and was collected on 2026-06-14. It gathers official cookbooks, real production deployments and agent archetypes for the skill to draw on. Its stated sourcing rule is that everything in §1–§3 traces to an official Anthropic cookbook, docs page or Claude/Anthropic blog post, while the authors' own unvalidated ideas are kept apart in §5, a backlog. The file also sets a limit on its own authority: "Live sources win over this file."